**Troubleshooting: HTTP 403 from Get Bundle Credential (Claude Tag, beta)**

*Symptom.* A request to `GET /v1/organizations/claude_tag/bundles/{bundle_id}/credentials/{credential_id}` fails. This endpoint belongs to the Claude API's beta Claude Tag organization API and retrieves one credential of a Bundle, meaning the record of a secret that the Bundle holds for an outside service.

*Find the specific code.* The status alone does not identify the problem, since all four of the endpoint's specific errors use HTTP 403. Open the response body and read `error.details.error_code`. The four listed values are:

- `api_key_scope_missing`
- `claude_tag_writes_not_enabled`
- `compliance_configuration_restricted`
- `organization_level_scoped_api_key_required`

Record the code along with the status whenever you log or report the failure.

*When the failure is none of these.* Those four codes are not the only way the call can fail. Like any method, Get Bundle Credential can also return the Claude API's general HTTP errors.

*Compare your headers with a reference request.* The endpoint accepts two optional headers. One is `anthropic-version`, a string. The other is `anthropic-beta`, an array of AnthropicBeta values. Anthropic's example request sets them this way:

```
anthropic-version: 2026-10-21
anthropic-beta: experimental-claude-tag-2026-10-21
```

*A result that only looks like a failure.* You may get a successful response and find that the token or key you expected is missing from it. Nothing went wrong in that case. Get Bundle Credential never includes the secret in its response, so repeating the request will not produce the value.